**Worked example: reading the Cloudinary Asset Management description against its tool list**

The Claude marketplace listing for the Cloudinary Asset Management MCP Server describes it as a comprehensive MCP server for managing Cloudinary assets. Its second sentence reads: "Upload, organize, search, and transform images, videos, and files with AI-powered tools." This exercise checks the words of that sentence against the tool names in the same listing.

**The three nouns.** The description mentions images, videos, and files. Each noun has a listing tool of its own: `list-images`, `list-videos`, and `list-files`. A fourth listing tool, `list-tags`, has no matching noun in the description.

**The verb "search".** Three tool names contain it: `search-assets`, `visual-search-assets`, and `search-folders`. With the four listing tools, they make a group of seven.

**The verbs "upload" and "transform".** Each appears in exactly one tool name, `upload-asset` for the first and `transform-asset` for the second.

**The verb "organize".** No tool name contains this word.

**Names the description does not mention.** Several tools use words that are absent from the description. `generate-archive` refers to an archive, `download-asset-backup` to a backup, and `get-usage-details` to usage. The server also includes `get-tx-reference`.

The check shows that three of the four verbs and all three nouns turn up in tool names, and that archives, backups, and usage details appear only in the tool list.